**Getting "Tool reference 'unknown_tool' not found in available tools". Cause?**

A `tool_reference` block, the pointer that tool search returns for a discovered tool, names a tool that isn't in your request's `tools` array. The Claude API needs that definition to expand the reference, so it returns a 400 `invalid_request_error` and doesn't process the request.

Give each tool that could be discovered a complete definition in `tools`:

```json
{
  "name": "my_tool",
  "description": "Full description here",
  "input_schema": {
    "type": "object"
  },
  "defer_loading": true
}
```

Compare the name in the error message against the `name` fields you send. Check follow-up requests too, since they need the same `tools` array as the first one: the search tool plus every deferred definition.